**Choosing an agent's main actions**

For an email agent, the most frequent actions might be defined as `fetchInbox` and `searchEmails`, the names Anthropic uses in its example from September 29, 2025. The reasoning is that Claude, when working out how to complete a task, primarily considers the actions that stand out in its context window. Anthropic recommends giving that place to what the agent should mainly do, with attention to context efficiency in the design. In the Claude Agent SDK these primary building blocks of execution are tools.